`{ role: "system", content: "Terse mode enabled - keep responses under 40 words." }` is an example of a Claude API mid-conversation system message used as a mode switch. Mode switches and injected state are the typical uses for these messages. In this TypeScript request it sits right after the latest user message, as the last entry in `messages`. The value of `model` must support mid-conversation system messages, or the API returns a 400.

```typescript
const response = await client.messages.create({
  model: MODEL_ID, // must support mid-conversation system messages
  max_tokens: 16000,
  messages: [
    ...history,
    { role: "user", content: userMessage },
    { role: "system", content: "Terse mode enabled - keep responses under 40 words." },
  ],
});
```